# Questions and Answers: Subagents and Context Pollution

These answers follow Anthropic's "Building multi-agent systems: When and how to use them", an article of January 23, 2026 about Claude Platform and Claude Code.

**What makes a system multi-agent?**
Multiple LLM instances run with separate conversation contexts, and code coordinates them. Each handles a distinct slice of the task, as when an orchestrator plans and a subagent researches.

**When do multiple agents beat one?**
From building these systems and working with teams running them in production, Anthropic identified three cases: context pollution degrades performance, tasks can run in parallel, or specialization improves tool selection or task focus. Elsewhere, it says, coordination typically costs more than it returns.

**What is context pollution?**
It is the build-up, in an agent's context, of material from one subtask that later subtasks do not need. Context windows are finite, and response quality can degrade as they fill. A subagent isolates the material by working in its own clean, task-focused context.

**How does the main agent look in code?**
In the article's example, an `OrderLookupAgent` class makes its own `client.messages.create` call to `claude-sonnet-5-5`, with separate messages and an order-details tool, and returns an extracted summary. `SupportAgent` injects the order status and purchase date rather than the full history (helper functions are left undefined):

```python
class SupportAgent:
    def handle_issue(self, user_message: str):
        if needs_order_info(user_message):
            order_id = extract_order_id(user_message)
            # Get only what's needed, not full history
            order_summary = OrderLookupAgent().lookup_order(order_id)
            # Inject compact summary, not full context
            context = f"Order {order_id}: {order_summary['status']}, purchased {order_summary['date']}"

        # Main agent context stays clean
        messages = [
            {"role": "user", "content": f"{context}\n\nUser issue: {user_message}"}
        ]
        response = client.messages.create(
            model="claude-sonnet-5-5",
            max_tokens=2048,
            messages=messages
        )
        return response
```